# Walkthrough: Giving a Mac a `/mnt/memory` in Four Commands

A self-hosted worker for Claude Managed Agents (beta) downloads memory stores into directories under `/mnt/memory`. On macOS, `mkdir` cannot create `/mnt`, since the root volume is read-only. The workaround builds the directory on the writable data volume and has macOS expose it through a symbolic link. You need administrator rights. Anthropic tested the procedure on macOS 26.7.1 with the `ant` CLI worker.

**1. Make the real directory.** Substitute the worker's username for `"$USER"` if the worker runs under another account.

```bash
sudo mkdir -p /System/Volumes/Data/mnt/memory && sudo chown "$USER" /System/Volumes/Data/mnt/memory
```

A different location is allowed if step 2's path matches it, though only `/System/Volumes/Data/mnt` has been tested.

**2. Declare `mnt`.** Run `cat -et /etc/synthetic.conf` first; tabs appear as `^I` and line ends as `$`. Skip ahead if you see `mnt^ISystem/Volumes/Data/mnt$`. Stop if a different line begins with `mnt`, because something else already defines `/mnt`. When the final line lacks `$`, end it with `echo | sudo tee -a /etc/synthetic.conf`. Then run this once only, as each run appends again; it creates a missing file:

```bash
printf 'mnt\tSystem/Volumes/Data/mnt\n' | sudo tee -a /etc/synthetic.conf
```

**3. Create the link without rebooting.**

```bash
sudo /System/Library/Filesystems/apfs.fs/Contents/Resources/apfs.util -t
```

**4. Inspect the outcome.**

```bash
ls -ld /mnt /mnt/memory
```

Expect line one to finish with `/mnt -> System/Volumes/Data/mnt` and line two to list the worker's user as owner of `/mnt/memory`. The worker can then start.